**Q: We're adding a Zoom Phone integration and I need numbers for capacity planning. What request rates does that API permit?**

The Zoom Phone API has its own table in the Zoom plugin's rate limiting guide, which is part of Anthropic's knowledge-work-plugins repository. The guide groups endpoints into four categories and lists two plan tiers:

| Category | Pro | Business+ |
|---|---|---|
| Light | 20/sec | 40/sec |
| Medium | 10/sec | 20/sec |
| Heavy | 5/sec | 10/sec |
| Resource-Intensive | 5/min | 10/min |

Resource-Intensive is measured per minute, while the other three are measured per second. Heavy and Resource-Intensive requests also share a daily limit: 15,000 on Pro and 30,000 on Business+, the tier that includes Business, Education, Enterprise and Partners accounts.